`allowedWorkspaceFolders`, when set, has Claude Desktop check each file read, search, and edit in an SSH remote session before it happens. On a Linux or macOS host, a Claude Code engine that gets no answer within about 10 seconds can check the path itself. It uses the list that was in force when the engine started. This fallback requires an engine started by Claude Desktop 6.6395.0 or later.